**How do I pull up the details of one specific group through the Claude API's compliance endpoints?**

Call the Get Compliance Group endpoint, `GET /v1/compliance/groups/{group_id}`. It looks up a single group by its ID and returns that group's record as JSON: its identifier, name, description, assigned role IDs, how it was created, and when it was created and last updated. You put the group's ID directly in the URL path, so a request for one group goes to an address like this:

```
GET https://api.anthropic.com/v1/compliance/groups/rbac_group_abc123
```

Each call covers the one group whose ID appears at the end of the path.